**Q: What's the curl command to get a Zoom S2S access token?**

The REST API preflight runbook in the partner-built Zoom plugin (Anthropic's knowledge-work-plugins repository) uses this command for the S2S (server-to-server) flow:

```bash
curl -X POST "https://zoom.us/oauth/token" \
  -H "Authorization: Basic $(printf '%s:%s' "$ZOOM_CLIENT_ID" "$ZOOM_CLIENT_SECRET" | base64)" \
  -H "Content-Type: application/x-www-form-urlencoded" \
  -d "grant_type=account_credentials&account_id=$ZOOM_ACCOUNT_ID"
```

It is a POST to `https://zoom.us/oauth/token`. The `Authorization: Basic` header holds the client ID and client secret, joined by a colon and base64-encoded. The content type is `application/x-www-form-urlencoded`, and the body sets `grant_type` to `account_credentials` and passes your account ID. Set `ZOOM_CLIENT_ID`, `ZOOM_CLIENT_SECRET` and `ZOOM_ACCOUNT_ID` first. The runbook expects a JSON response, not an HTML error page.